Messages API support for citations reaches three cloud ecosystems in addition to the Claude API. Citations return the passages in supplied documents that back Claude's claims. AWS accounts for three platforms: Amazon Bedrock, Amazon Bedrock (bedrock-runtime) and Claude Platform on AWS. Google Cloud accounts for two: Claude Models on Google Cloud in its Anthropic managed and Google managed forms. Microsoft Foundry completes the list.